# `POST /v1/messages/batches` in the Claude API

`POST /v1/messages/batches` is the Create a Message Batch endpoint of the Message Batches API on Claude Platform. It accepts a batch of Message creation requests, which lets a developer have multiple Messages API requests processed at once. Processing starts immediately after the Message Batch is created. Completion is not instant, however: a batch can take up to 24 hours to finish.

```
POST /v1/messages/batches
```